A furniture maker dreads closing the books and asks Claude to build one thing that handles all of it. Her request is close to "Manage my whole month-end", which the `build-agent` skill in Anthropic's Small Business plugin uses as its example of a task too big for one skill.

The skill's capture guide tells Claude to say so and propose a split:

```
That's really three things: reconciling the accounts, chasing the gaps, and
writing the summary. Building it as one skill means it breaks in ways that are
hard to find.

Want to start with the reconciliation? It's the part that takes longest, and
the other two get easier once it exists.
```

The guide's advice is to start with the piece that takes the most time by hand. It holds that momentum matters more than completeness here, because an owner with one working skill builds three more.